`CLAUDE_RUNNER_USE_GIT_PROXY` is the environment variable that, set to `1`, turns on the Anthropic git proxy for a Claude Code self-hosted runner, just as the `--use-anthropic-git-proxy` flag does. Removing the proxy setting means clearing both: take the flag out of the runner's command, and delete the variable from wherever it was set, such as a pod spec or a Compose file. In a shell:

```bash
unset CLAUDE_RUNNER_USE_GIT_PROXY
```

Self-hosted environments are in public beta on Team and Enterprise plans.